**Setting organization-wide rules for Claude Code plugins**

A Claude Code plugin can run arbitrary code with the user's privileges, so an organization may want one set of plugin rules for all its members. An administrator can decide which marketplace sources are allowed or blocked, force certain plugins on, disable `--plugin-dir`, `--plugin-url` and `CLAUDE_CODE_PLUGIN_DIRS`, accept only hooks that come from force-enabled plugins or from the enforced settings themselves, and block claude.ai account plugins in terminal sessions with `syncClaudeAiPlugins`. The mechanism that enforces all of these rules is Claude Code's managed settings.